Example text in Section 10.1.1.2 of the NIH/FDA clinical protocol template in the anthropics/healthcare clinical-trial-protocol skill, offered as a guide to customize, calls informed consent a process. It is initiated before the individual agrees to participate and continues throughout participation. The investigator gives a verbal explanation, suited to the participant's comprehension, of the study's purposes, procedures and potential risks and of participants' rights. Participants can review the Institutional Review Board (IRB)-approved form and ask questions before signing, and should have the chance to discuss the study with family or surrogates.